# How to check private CA certificates before updating to Claude Desktop 19.28495.1

This procedure is for administrators of Claude Desktop on 3P (third-party inference) whose certificate chain includes a private root or intermediate certificate, for example from a proxy that intercepts TLS. In version 19.28495.1 or later, the agent (the Claude Code engine that runs sessions in the Claude and Code tabs) can refuse such a certificate when it isn't marked as a certificate authority or when its extended key usage leaves out server authentication. Affected sessions report `Unable to connect to API (INVALID_PURPOSE)`, and they can do so even though **Test connection** succeeds. Run the check before devices update.

1. List every private root and intermediate certificate in the chain. Each one needs its own check.
2. Save one certificate, alone, in PEM format under the name `corp-ca.pem`.
3. Print its details in a terminal:

   ```bash
   openssl x509 -in corp-ca.pem -noout -text
   ```

4. Read the output for two things: `CA:TRUE`, and, if the certificate has an extended key usage, the entry `TLS Web Server Authentication`. With both conditions met, the certificate keeps working after the update.
5. For any other output, update a single device first and start sessions on it.
6. If those sessions fail with `INVALID_PURPOSE`, get the certificate reissued. Install the reissued certificate in every place that holds the old one, which means on devices and also on your proxy or gateway.
7. Remove the old copies once the reissued certificate is installed everywhere.
8. Repeat from step 2 with the next certificate in the chain.